After weeks without trouble, a chess-coaching app's streamed reply breaks off with an API error. The developer never configured anything special about the conversation and can't see where the error comes from. The app uses the Python SDK's tool runner, a beta helper that runs tools and manages conversation state, with `claude-opus-5-6`.

One default is worth knowing here. Where message threads are available, the runner uses one without being asked. In the rare case that a response doesn't match your schema, some streams in a thread end with an API error. The same kind of mismatch is what the stop reason `schema_enforcement_failed` can report on models later than Claude 5.5, so the app should handle both the stop reason and the error. A thread is optional: the runner can also be run without one.